A test written by Sofia, a QA engineer, asks for one result per page when looking up a bot identity's workspaces and asserts that exactly one row comes back. The assertion fails on the first page, which holds two rows.

Two rows is expected behavior. On the Claude API's List Workspaces For Service Account endpoint, `GET /v1/organizations/service_accounts/{service_account_id}/workspaces`, a request with `limit=1` may return up to 2 entries on the first page. This applies when the service account has no explicit default-workspace membership. The implicit membership, marked `implicit: true`, is then returned first, and one explicit membership can accompany it so that a pagination cursor can be derived.

Sofia changes the test to allow up to two entries on the first page at `limit=1`, then follows `next_page`. Her test credential remains an OAuth access token with the `org:admin` scope, since Admin API keys are not accepted.